A continuous-improvement lead has just watched a job close and would like a report that sets the quoted hours beside the real ones. The quote-build skill of the Claude for Manufacturing plugin does not offer that report. Its hours-ladder reference states: "The comparison itself is not built yet."

What the skill does keep is the operation record, stored with each quote. For every operation it includes the part, the revision priced to, `op_seq`, setup and run as low, expected and high with units, the quantity breaks, every source cited and the date derived. The reference says that this is enough to compare against the actuals when the job closes, by part, revision and operation. The lead therefore has the estimate side of the data on file, without a built step that performs the match.